# Code review: request parameters for a resumable batch job

A teammate is adding Resumable Messages (beta) to a job on Claude's Message Batches API, so that requests which pause mid-turn can be continued with a resumption token. The review covered the follow-up logic and these first-round `params`, shown without their messages:

```json
{
  "model": "claude-opus-5-6",
  "max_tokens": 32768,
  "resumption": {"type": "enabled"}
}
```

**Approved: the opt-in field.** `resumption` belongs in the `params` of every request the job might resume. The batch must also be created with the `resumption-2026-10-08` beta header, and that applies to follow-up batches too. SDK users call the beta batch methods.

**Rejected: a proposal to add `server_timeout_minutes`.** A batch request can't set that field. The job also shouldn't assume that requests halt at the default server timeout, because a batch request might keep running past it. A pause that does occur needs no special handling.

**Change requested: only the last response is sent back.** The follow-up must end with one `assistant` message that gathers the `content` blocks of every response in the turn. After two pauses, that means blocks from both. If nothing is complete yet, the message is left out.

**Change requested: streaming copied from the live path.** Batches don't support streaming, so the resuming request must not stream.

**Change requested: a single retry.** A resumed request can pause again. Keep checking and resending until the turn ends.

**Change requested: the token is assumed to exist.** A request can stop early with no token, and a refusal in a batch never has one. Both cases need a branch that doesn't read a token.